A recruiting tool needs a candidate's name and email address from each cover letter. Its developer currently asks Claude for the details in prose and digs them out with regular expressions, which break whenever the wording shifts.

JSON outputs, part of structured outputs on Claude Platform, replace that workaround. The developer describes the structure in one of two ways, as a JSON schema or as a type in their programming language, and sends it with the request. A raw schema goes in `output_config.format` with `type: "json_schema"`. In the Python SDK, a Pydantic model can serve as the type.

Claude returns JSON that follows the schema in the response's text content block, for example:

```json
{
  "name": "John Smith",
  "email": "john@example.com"
}
```

The recruiting code reads that text block and parses it as JSON, or lets an SDK helper parse it into the type.